Before connecting anything, the owner of a bicycle repair shop wants to know how much of his Fastmail account an AI assistant could reach. Is it only the inbox, or more? The Fastmail MCP server in the Claude marketplace lists 24 tools. MCP is an open standard for how AI clients such as Claude talk to external data and tools, and each listed tool is a named action. The set covers email (for example `search_email` and `draft_email`), calendars (such as `create_event` and `rsvp_event`), contacts (such as `search_contacts`) and notes (such as `create_note`). It also has `list_identities` and `set_memo`. The reach therefore goes well beyond the inbox, and Fastmail says Claude acts on the real account.